**Q: I've been combing the SDK for something like a "start workflow" method for Claude Managed Agents, and for the permission that governs it. What am I missing?**

Neither exists. In the Managed Agents beta, a workflow run (the background execution of an agent-written program that coordinates many agents) starts without an extra API call. You describe the job in a `user.message`, and the agent determines from that description whether a run is warranted and when to begin it.

Your lever is instruction. Say when a run should be used, either in the `user.message` or in the agent's system prompt.

Permission policies won't hold a run at the gate. They cover the tools that the run's agents call, not the act of starting the run. Dynamic workflows require the `multiagent_20261001` type, which isn't offered on Amazon Bedrock.